MCP servers, web search and web fetch in Claude Managed Agents run on Anthropic's side. For that reason neither the signed ceiling of the openshell-policy quickstart (its limit on an agent's network access) nor the operator's firewall restricts them. The quickstart refuses, at admission, a session that has any of these tools unless the profile for that kind of agent accepts them. The check runs when a work item arrives and looks at the agent as the API reports it.